After hearing that his publishing company now has Claude's work running on American servers, a developer named Tomás has three questions. Is the script he wrote against the Claude API covered? Are saved files now kept in the US? And what about the connectors the editors use with Claude?

The company turned on Claude Enterprise's US-only inference setting. Inference means the model's processing of a request, and with the setting on, it runs on US servers across every Claude app. That is the extent of it. Anthropic states that the setting doesn't apply to the Claude API, so Tomás's script is outside it. The setting also doesn't control where data is stored, and it doesn't control where connectors process data. Tomás can tell the editors that the model's processing in their Claude apps happens in the US, while storage and connector processing are not governed by this switch.